**Q: My AI scanner turned up a pile of findings in an open-source library. Is it true maintainers may ignore reports that look machine-written?**

It's true of many of them, Anthropic says. Its post "Preparing your security program for AI-accelerated offense" states that open-source maintainers are already receiving large volumes of low-quality automated reports, and many have started ignoring anything that looks AI-generated. When you scan your own dependencies, open-source projects or vendor products and report findings upstream, the quality of those reports determines whether anyone acts on them. Adding to the volume without adding signal, Anthropic warns, makes the problem worse for everyone, including you as the reporter.